**Incident review: a security setup script rejected with 403 by the Claude Admin API**

*What happened.* An engineer ran a script against a Claude Console organization to adjust its protection and monitoring settings. Each of these requests under `https://api.anthropic.com/v1/organizations` came back with status 403:

```
POST   /ip_allowlist
POST   /compliance_settings
POST   /telemetry_destinations
POST   /telemetry_destinations/{destination_id}
POST   /telemetry_destinations/{destination_id}/workspaces/{workspace_id}
DELETE /telemetry_destinations/{destination_id}/workspaces/{workspace_id}
POST   /telemetry_destinations/{destination_id}/test
DELETE /telemetry_destinations/{destination_id}
```

The first line replaces the IP allowlist and the second switches the Compliance API on or off. The other six add an OpenTelemetry destination, change one, add or remove a workspace on it, test it and delete it.

*Diagnosis.* The field `error.details.error_code` held `api_key_sensitive_actions_disabled`, which says that an API key was sent. All eight requests are sensitive actions, the Admin API's name for requests that can change access, weaken protections or move data. By default no type of API key can perform them. They call for an access token with the `org:admin` scope, whose short lifetime limits the damage from a leak.

*Why the token was ignored.* The engineer had an access token, but the shell still exported `ANTHROPIC_API_KEY`. With a key and a token both set, the SDK and the `ant` CLI send the key.

*Fix.* The engineer kept the token and cleared the variable before running the script again:

```bash
unset ANTHROPIC_API_KEY
```

*Follow-up.* The team noted that testing a destination is sensitive as well, so even the verification step needs the token.